Kenji's engineering institute had pointed the standalone Claude Science app at its own package mirror, the organization's chosen place to get software packages from. With Claude Science now part of Claude, he has started drafting instructions so that each of forty researchers can re-enter it on their own computer.

Unless his is a HIPAA organization, he can drop the draft. An organization's package mirror from the standalone Claude Science app carries over to the virtual machine on members' computers. In HIPAA organizations it doesn't carry over.

Kenji shouldn't generalize from this one item, since most app settings don't transfer to Claude Science in Claude. Modal, NVIDIA BioNeMo NIM, and custom connector settings don't come over, and he should still review plugins, connectors, network access, and memory when he sets up Claude Science.